**I'm writing a parser for memories fetched through Amazon Bedrock. What fields should I expect in a successful response?**

The example 200 response from the Claude API's Retrieve a Memory endpoint on Amazon Bedrock has ten fields, shown here mostly with placeholder values:

```json
{
  "id": "id",
  "content_sha256": "content_sha256",
  "content_size_bytes": 0,
  "created_at": "2019-12-27T18:11:19.117Z",
  "memory_store_id": "memory_store_id",
  "memory_version_id": "memory_version_id",
  "path": "path",
  "type": "memory",
  "updated_at": "2019-12-27T18:11:19.117Z",
  "content": "content"
}
```

This is a `BetaManagedAgentsMemory` object, a text document at a path in a memory store, and `type` has the value `"memory"`. Make your parser tolerate a `null` in `content`, which happens when the response uses `view=basic`. The fields `content_size_bytes` and `content_sha256` are always set.